Technicians at a farm-equipment dealer work through day-long repair chats in an app that calls Claude with InvokeModel on Amazon Bedrock (`bedrock-runtime`). The team wrote its own "recap this chat" prompt and wants a supported replacement.

On-demand compaction does this: a request with `"compaction": {"type": "summarize"}` returns a signed summary block that takes the place of earlier messages. On `bedrock-runtime` it is in beta through the InvokeModel API, and the beta, `compact-2026-09-04`, goes in the request body. Later requests carrying the block need the beta as well.

Supported models on `bedrock-runtime`:

- Claude Opus 4.6, 4.7, 4.8, 5, 5.5 and 5.6
- Claude Sonnet 4.6, 5, 5.5 and 5.6
- Claude Haiku 5.5
- Claude Fable 5, 5.1 and 5.2
- Claude Mythos 5.1 and 5.2

Claude Mythos 5 and Claude Mythos Preview aren't listed for it.